# Decision guide: which "Verified" do you mean?

Anthropic's directory, the catalog of plugins and connectors inside Claude, uses the word Verified for two separate things: a label on a listing and a status for an organization. Only the second has a request path.

**You want the Verified label on your MCP connector listing.** No separate application exists for it, because Anthropic decides the label. Anthropic may escalate a listing to Verified review, where a reviewer tests every tool against the connector pre-submission checklist. Your part is to work through that checklist so that each tool holds up if the review happens.

**You want a better position in the directory.** Placement works the same way. Anthropic decides where a listing appears, and there is no separate application to file.

**You want Verified status for your organization.** This one you can ask for:

1. Open the **Submissions** page of the developer portal at claude.ai/directory/manage.
2. Select **Help and appeals**.
3. Select **Request verified**.

The request requires a paid plan and a proven domain. A person at Anthropic makes the decision. Organization status is separate from the label on a connector listing, so this request isn't an application for the connector's label.

**You want people to sign up for your product while connecting.** A developer can add Claude as a sign-in option, which lets people create an account with the product as they connect. The option is for Verified MCP connectors, so it depends on the connector's label.

| Goal | Can you request it? |
| :- | :- |
| Verified label on a listing | No separate application |
| Placement in the directory | No separate application |
| Verified status for your organization | Yes, with **Request verified** |